Development speed, more than quality gating, is the larger benefit that automated evaluation brings to long-running agents. The route there begins with manual "reflections," in which people review how an agent performed; those reviews then serve as a roadmap for automated evals that shorten the dev cycle. This position departs from the conventional view of evals as a reliability gate, and it belongs to the team at Outtake, which reached it while building its Recon Agent cyber investigator with Claude Code and the Claude Agent SDK.